**The environment fingerprint's five items**

The environment fingerprint in eval hill-climbing of a Claude-powered app captures the repo commit, lockfile hash, local patches or stubs, disabled tools and model id. It is stored with the baseline, the run of the unmodified app, and checked again before each round's run. If it has changed, the comparison with the baseline is broken and a new baseline has to be taken.